A site reliability engineer can follow a checkout request through every service except one step: the call to Claude, which a colleague has wrapped in hand-written stopwatch logging. He wants that call to appear on the same timeline as everything else.

Version 12.56.0 (2026-10-14) of the Anthropic C# SDK added native support for OpenTelemetry tracing, the open standard that records each operation as a timed span. To get the SDK's spans, the app adds this source, including the trailing asterisk, to its tracer provider:

```
com.anthropic.sdk.csharp*
```

If he later wants the tracing off for one deployment, there are two ways to disable it. He can initialize the client with `OpenTelemetry = false`, or he can set an environment variable:

```
ANTHROPIC_OPEN_TELEMETRY=false
```